**First time using an API key here! I'm building the Python MCP chatbot client. Do I just paste the key into client.py?**

Keep it out of the code. The Python chatbot client from the Model Context Protocol (MCP) tutorial needs an Anthropic API key, which you get from the Claude Console. Store it in a `.env` file, then add that file to `.gitignore`:

```bash
echo "ANTHROPIC_API_KEY=your-api-key-goes-here" > .env
echo ".env" >> .gitignore
```

In `client.py`, `load_dotenv()` from the `python-dotenv` package loads the environment variables from `.env`:

```python
from dotenv import load_dotenv

load_dotenv()
```

Replace `your-api-key-goes-here` with your real key. Your `ANTHROPIC_API_KEY` must be kept secure, so add the `.gitignore` line when you create the file.